`grading_result` is a field of each iteration in `history.json`, the Improve mode version record used by the skill-creator plugin in Anthropic's anthropics/claude-plugins-official repository. It takes one of four values: "baseline", "won", "lost" or "tie". In the schema's example, version v0 carries "baseline", while v1 and v2 both carry "won".

```json
"grading_result": "won"
```